**Our router sometimes hands a Claude Fable 5.2 chat to a different model. Do we have to strip the thinking blocks, do we pay for them, and can we see what got lost?**

The API does the stripping. When a router switch, a client-side retry or a classifier refusal fallback moves a conversation from Claude Fable 5.2 to another model, it drops whichever thinking blocks the new model can't read. The request succeeds, and the dropped input tokens aren't billed.

For visibility, send the `thinking-binding-controls-2026-08-01` beta header. With it, `input_transformations` lists each dropped block with `reason: "model_binding_mismatch"`, which you can log to see when a switch cost the conversation its earlier reasoning.